# Design note: security controls in the MCP extension lifecycle

**Context.** Model Context Protocol (MCP) extensions pass through Experimental, Beta and Stable stages under SEP-3392 (Extension Lifecycle), a Final process proposal created 2026-09-25. In the first two stages, changes need approval from the Extension Maintainers only.

**The accepted risk.** Fast iteration has a price that SEP-3392 names openly. Since Core Maintainers do not review Experimental and Beta iteration, someone may implement an insecure design before a person with security expertise has read it. Sending every change through Core Maintainer review was rejected because it would bottleneck extensions on a process that already takes months.

**Controls that offset it.**

1. *Opt-in use.* No stage turns an extension on. Experimental, Beta and Stable extensions are all disabled by default, and an implementer has to enable one on purpose.
2. *Review at the stage boundaries.* An Extensions Track SEP, the proposal type for extensions, is the condition for entering Beta, and its Security Implications section is part of that condition. Stable entry adds a second full SEP review.
3. *Advance visibility.* A change to a Stable extension becomes effective only together with a core protocol revision, and it can be read in the extension's `draft/` directory before then.
4. *Removal.* Core Maintainers retain the power to archive an extension whatever its stage. A reported vulnerability is one example of a reason to do so.

**Consequence for implementers.** The Beta label shows that a design was reviewed on entry to Beta. It does not show that later Beta changes received Core Maintainer review, since iteration inside Beta proceeds without it.